Midway through a job, a project-management bot built on Claude Managed Agents needs access to another MCP server. Its developer sends one session update that renames the session, adds the server and attaches a vault ID, which is a reference to MCP credentials. The request is rejected.

The vault ID is the problem. `vault_ids` is create-only, and any update request that sets it is rejected. The rules for updating a session are:

- `title` and `metadata` can be overridden.
- The session-local `agent.tools` and `agent.mcp_servers` can be overridden.
- `budget`, the spend cap, can only be changed or removed.
- `vault_ids` can be set only at creation.

She can resend the rename and the server change without `vault_ids`. To use the additional vault, she supplies it when creating a session, so credentials the bot may need are best planned before the job starts.